Why can't a Claude API client carry an API key and an authentication token at once anymore? Both kinds of credential now use the same HTTP header, `Authorization`, and so the SDKs for API version `2026-10-21` keep a single credential per client. Older clients had room for two, because the key traveled in `X-Api-Key` while the token used `Authorization`. Python v1, TypeScript v0 and C# v12 transmitted the pair whenever both were present.